An impossible task could keep a Ralph loop in Claude Code running without end, since `/ralph-loop` has no iteration limit by default. Two precautions are recommended. The first is always to set a limit, as in this example:

```bash
/ralph-loop "Try to implement feature X" --max-iterations 20
```

The second is to write fallback instructions into the prompt, for example that after 15 iterations without completion the agent should document what is blocking progress, list what was attempted and suggest alternative approaches. The README of Anthropic's Ralph Loop plugin groups this advice under the heading "Escape Hatches".